**Top-level `cache_control`**

`cache_control` is available as an optional top-level body parameter of the Claude API's beta Messages endpoint (`POST /v1/messages`), where it takes a `BetaCacheControlEphemeral` value or `null`. Set at this level, it automatically applies a cache_control marker to the last cacheable block in the request, so you do not have to attach the marker to that block yourself.